A team auditing the models its Claude API integration called in mid-2025 had a reason to note June 30, 2025. Anthropic announced a model deprecation that day, and the announcement concerned a single model from the Opus line. It arrived between the launches of Claude Opus 4 on May 22, 2025 and Claude Opus 4.1 on August 5, 2025. The deprecated model was Claude Opus 3.